Mei-Ling, a data engineer at an insurance firm, wrote a small add-on in a local folder and tries to start Claude Code with it. The program quits at once:

```bash
claude --plugin-dir ./any-mod
```

The message starts with this text:

```text
--plugin-dir is disabled by your organization's managed settings (disableSideloadFlags)
```

The exit comes from policy. Her administrator set `disableSideloadFlags` to `true` in Claude Code's managed settings, the settings an organization deploys to its users. With that setting, Claude Code rejects `--plugin-dir` at startup, so a mod (a plugin that runs code inside Claude Code) can't be loaded from a directory through that flag. The same setting rejects `--plugin-url`, `--agents` and `--mcp-config`, and keeps mods that Claude writes during a session from loading. Administrators can run this same command on a test machine to confirm that the setting is in force.